**After resuming an interrupted Claude stream, I always glue the two parts together with a space. Sometimes I get broken words. Why?**

Because the interruption doesn't always land on a word boundary. Text in a Messages API stream arrives in pieces that can end partway through a word, so the correct join depends on where the break fell. If it fell between two words, add a space: saved text ending in "appears as" plus resumed text starting with "a single" becomes "appears as a single". If it fell inside a word, add nothing: "and distri" plus "butes" should become "and distributes", and a space would split that word in two. Always adding a space handles only the first case.